The `model` argument of `client.messages.count_tokens()` has to change whenever an app moves its Claude API requests to another model. Each request then needs to be counted with the new model, because models don't all split text into tokens the same way. A PDF that was under the app's token limit on the old model can be over that limit on the new one. For an app moving to Claude Opus 5.5, the Python counting call becomes:

```python
count = client.messages.count_tokens(model="claude-opus-5-5", messages=messages)
```